**Passing background results to Claude**

A background hook in Claude Code can tell Claude what it found, though the text stays out of the terminal and the user won't see it there. Delivery happens on the conversation turn that follows the hook's exit, unless the text is repeated output from a `SessionStart` hook. To use this channel, an async hook (`"async": true`) places its message in the `additionalContext` or `systemMessage` field of its JSON response.